Deleting a transcript is up to you in Claude Managed Agents: until you do so, it persists. The transcript belongs to a session, which is a stateful resource. Creating the session with async tools on, by setting `async_tools` to `{"type": "enabled"}`, leaves this unchanged. That beta feature, which keeps the agent working during its tool calls, has no eligibility for zero data retention (ZDR) unless the Managed Agents are self-hosted and under Legacy ZDR.